Retrying with a different version is the recommended reaction when a server on Model Context Protocol (MCP) revision `2026-07-28` refuses a request because of its protocol version. The client SHOULD pick a mutually supported version and repeat the request, or show the user an error when the two sides have no version in common. The candidates come from the `supported` list that the server includes in its `UnsupportedProtocolVersionError`.